Reading about individual features hasn't helped Kenji, a junior developer at a market research agency, picture how they fit together. He wants to watch someone assemble one working agent that looks things up, reads a file, talks to another system and hands back a tidy answer.

"Claude in Microsoft Foundry: Tool Integrations in Practice", an on-demand webinar on claude.com about Claude in Microsoft Foundry hosted on Azure, includes a build like that. The agent it shows does five things. It uses tool search to pick the right tool. It searches the web. It pulls in a document. It calls an external tool through the MCP connector. It returns a result shaped with structured outputs. These steps belong to a single agent, so Kenji sees the tool integrations combined in one workflow that the session builds from scratch.